**There are two dated betas for server-side fallbacks on the Claude API. If I want to hardcode just one, which is safe?**

Hardcode `server-side-fallback-2026-07-01`, because it covers both ways of writing `fallbacks`. The parameter takes either the string `"default"` or an array, and the required beta depends on which form you send:

- With `"default"`, the request needs `server-side-fallback-2026-07-01`.
- With the array form, either `server-side-fallback-2026-07-01` or `server-side-fallback-2026-06-01` works.

The June value is therefore enough only while every request uses an array. Once any code path sends `"default"`, that path needs the July value. Keep in mind that server-side `fallbacks` are a beta feature confirmed only on the first-party Claude API.